A spreadsheet add-on cleans up column headers with Claude. Its settings panel has a slider for how hard Claude works and a checkbox labelled "answer without reasoning". The developer wonders whether every slider position can be combined with the checkbox.

On three models it cannot. The slider maps to effort, and the checkbox maps to turning off thinking through `thinking.type` on the Claude Messages API. Claude Sonnet 5.5, Claude Haiku 5.5 and Claude Opus 5 turn thinking off only at `high` effort or lower, so the panel should cap the slider at `high` whenever the box is ticked.

The checkbox also sends a different value per model:

- Claude Sonnet 5.5: `between_tools`
- Claude Haiku 5.5: `disabled`
- Claude Opus 5: `disabled`

On models with this limit, effort can't change partway through a conversation, so the add-on should fix it at the start.